**Every chat message should come with a matching `claude_chat_viewed` event in the Compliance API Activity Feed, right? My counts don't line up at all.**

No, the two aren't paired. The `claude_*_viewed` activity types, which include `claude_chat_viewed`, follow each app's loading pattern. A stretch of time can therefore contain chat messages and no `claude_chat_viewed` activities, and that on its own doesn't indicate missing data.

Activity volume isn't a completeness check for the feed. If you suspect a real gap, rely on a correctly paginated traversal and on the overlap or reconciliation pass used with window polling, the pattern that fetches time windows bounded by `created_at.gte` and `created_at.lt`.